To get a list of automated evaluations from Zoom's Quality Management API, a client sends this request against the base URL `https://api.zoom.us/v2`:

```
GET /qm/automated_evaluations
```

Note the underscore and the plural form in the path. The endpoint inventory kept by the Zoom plugin in Anthropic's knowledge-work-plugins repository files this call under the Evaluations tag and gives its operation ID as `ListAutomatedEvaluations`.